A seventh-grade science teacher has a notebook full of half-formed ideas for a unit on ecosystems and already uses Claude to think through her plans. What she lacks is a way to get from a rough idea to something students can actually work on.

Brisk Teaching is a connector listed in the Claude marketplace on claude.com that addresses this gap. Its listing says it "brings your classroom toolkit into Claude," and it names three kinds of output that ideas can become: interactive student activities, standards-aligned materials and teaching resources.

To find it, she opens the Brisk Teaching page at claude.com/marketplace/plugins/brisk-teaching, where an "Add to Claude" link opens in a new tab. Her ecosystem notes could then be the starting point for an activity, a set of materials aligned to standards, or another teaching resource.